"Recalculating fees, carry, and waterfalls" is a fund finance use case in Anthropic's guide "The AI investment firm". It depends on having side-letter and LPA (limited partnership agreement) terms in a structured table. With that table in place, code recomputes management fees, incentive fees, and carry from the fund documents, investor by investor. Claude explains any differences from the fund administrator's figures.